Can a developer on Microsoft Foundry or Vertex AI receive a long tool input in fragments as it is written, without waiting for the whole parameter? Yes, for all models, and the same holds on Amazon Bedrock, Claude Platform on AWS, Claude Models on Google Cloud (Anthropic managed) and the Claude API itself. The tool field responsible is `eager_input_streaming`. Rejections remain possible from proxies or gateways, and older Bedrock deployments of Haiku 4.5, Sonnet 4.0 / 4.5 and Opus 4.5 / 4.6 have answered the field with a 400.